A mapping company's monthly report tallies how many Claude settings each Slack workspace supplies to its channels. The developer wonders which entries carry a workspace ID and which have nothing to count against.

The answer lies in the `type` of each object in `sources`, which the Claude Tag API (beta, Claude Enterprise organizations only) uses to name where a value comes from. An entry like this one belongs in the tally:

```json
{"type": "slack_workspace", "slack_workspace_id": "slws_011CZkZnWa7xPc3uJfZe5LgT"}
```

With this type, `slack_workspace_id` is never `null`. The value comes from the workspace or from settings stored on its Grid, so the report's column label should cover both.

Two types have no ID field at all. `slack_default` means the organization's Slack defaults, and `default` means the built-in default. The report can give each its own row, keyed by `type` alone.